While drawing an architecture diagram for a recipe-planning app, a developer labels every arrow with the company that handles the data on it. The app reaches Claude with AWS credentials, so he has written "AWS" on all of them.

For Claude Platform on AWS, the Anthropic-operated service that is billed and accessed through AWS, those labels need splitting. Anthropic is the data processor for inference inputs and outputs, meaning the prompts the app sends and the responses Claude returns. AWS processes billing and identity metadata under the marketplace model. The arrangement is a commercial integration for billing and access, and the models run on Anthropic-managed infrastructure.

On the diagram, ingredient lists and generated meal plans therefore carry Anthropic's name, while billing and identity metadata carry AWS's. Customers using Claude through Claude Platform on AWS are subject to Anthropic's data use terms.